**Q: Our startup time shifted last week and nobody on the team can say why. Which part of the Bitmovin plugin for Claude deals with that?**

Use `bitmovin-observability-root-cause-analysis`. This skill in the Bitmovin plugin performs root-cause analysis for a video QoE (quality of experience) metric that moved, and startup time is among the metrics it names. Rebuffer ratio, error rate, bitrate and video-start-failures are the others listed. The skill does its analysis using the Bitmovin Observability MCP (Model Context Protocol). It differs from `bitmovin-observability-ad-report` in the same plugin, which produces a snapshot-style ad operations report for a Bitmovin Analytics license.